To color business logic, agents and processors in a light-themed architecture diagram, the Playground plugin's code-map template specifies the node fill #dcfce7 (green-100). Nodes are the rounded rectangles that represent components on the diagram's SVG canvas. In `code-map.md`, published by Anthropic in the anthropics/claude-plugins-official repository, these three kinds of component make up the layer named Agent/Logic.